Suppose a Zoom meeting starts and ends, yet the webhook endpoint never receives `meeting.started` or `meeting.ended`. The place to look is Event Subscriptions in the Zoom Marketplace, since the stated cause of missing events is an inactive subscription. That advice comes from the partner-built Zoom plugin for Claude, whose guide "Meeting Details with Event Subscription" also lists configured event subscriptions for meeting events among its prerequisites.